Wen coordinates customer education at a software company. The guidance Claude is given for her Slack channel may be assembled from text written in more than one place, and she wants to know who contributed and in what sequence.

Her Terraform administrator can read that from `sources.instructions`, a read-only attribute of the `anthropic_beta_claude_tag_slack_channel` resource. This resource, part of the Anthropic Terraform provider (public beta), represents a Slack channel set up for Claude Tag. A settings level is a place where a setting can come from, such as the channel or its workspace.

`sources.instructions` is a list of every settings level that contributes text to `instructions`. The entries run broadest first, which is the order in which their text is joined, so reading down the list follows the joined text from its start. When no level contributes any text, the list is empty.